**Checking what an MCP tool returned**

Verifying a tool on a Model Context Protocol (MCP) server means confirming both that the call succeeded and that the output is the expected one. After a call such as `read_doc_contents` on "deposition.md", the developer can view the success status together with the real returned data. Both are displayed by the MCP Inspector, the Python MCP SDK's built-in browser tool for debugging servers.